The basic custom tool streaming loop for Claude Managed Agents, which reads one stream in TypeScript and awaits each call inline, has a pitfall with interrupts. If an interrupt closes a call before the tool starts, the loop runs the tool anyway. One example is an interrupt that comes while someone is still approving a call marked `evaluated_permission: "ask"`. The reference custom tool loop, which tracks each call's state from the session's own events and needs `@anthropic-ai/sdk` 1.19.0 or later, handles this case.